While adapting the webhook-demo agent from anthropics/claude-quickstarts for his startup, a backend developer wanted to strip out labels that pointed back to the sample, but he feared that deleting them would break something. The frontmatter of `agents/webhook-demo.md` holds two metadata keys:

```yaml
metadata:
  anthropic_quickstart: self-hosted-sandboxes/webhook-demo
  anthropic_cookbook: claude-quickstarts/self-hosted-sandboxes
```

Both are marked safe to remove. The key `anthropic_quickstart` names the example within the quickstart, and `anthropic_cookbook` tells Anthropic which quickstart the agent came from. He can delete either key or both and then run `ant apply` again, which publishes a new version of the same agent. The `tools` entry in the same frontmatter is different: it is required and must stay `agent_toolset_20260401`.